**Turning off fork subagents in Claude Code**

After October 16, 2026, when Claude Code 2.1.302 shipped, users of the desktop app, VS Code, the Agent SDK and `claude -p` got fork subagents (`subagent_type: "fork"`) without opting in, matching the existing terminal default. Under `claude mcp serve` they are not offered at any time. Anyone who doesn't want them in the other places can disable them by setting `CLAUDE_CODE_FORK_SUBAGENT=0`.